A team lead at an education company, Yuki, oversees several features built on the Claude API. One writes course announcements, one builds study guides and one drafts feedback for learners. She needs a way to decide which prompts should stay whole and which should be split up.

Splitting a task into smaller requests that run in sequence is called a chaining workflow. It is particularly useful in four situations:

- The task is complex and has multiple requirements.
- Claude consistently ignores some constraints in a long prompt.
- Outputs need to be processed or validated between steps.
- Each interaction should stay focused and manageable.

Yuki checks each feature against this list. The study guide prompt has many requirements and keeps dropping a few of them, so she divides it into sequential requests first.